Dialogue for side characters in a fantasy game comes from the Claude API. The studio's prompt contains workarounds added long ago to coax an older model along. When the developer tries a newer Claude model on his eval, a scored set of test scenes, it ranks below the old one and costs more. He is ready to reject the upgrade.

That ranking may reflect the prompt rather than the model. Newer Claude models follow legacy prompt scaffolding more literally than older ones. A model swap judged under a dated prompt can therefore mis-rank the models, and it can even add cost.

The fix is a matter of order. He should audit the prompt for dated content with the `prompt-audit` procedure, check the request parameters against the current API surface, and then rerun the comparison. The scores from before the audit should not decide which model ships.